**We're a small startup too. Did Orange get much help from Anthropic itself, or only the model?**

Orange, a small manga startup, counted the support it received as something that set Anthropic apart. Rei Kuroda, the company's VP of Studio Localization/Head of International Business, praised three teams by name in Anthropic's case study: "The sales, support, and marketing teams were fantastic. AI companies don't usually offer so much support for startups, but the Anthropic team is unique in that regard." This is Kuroda's account of Orange's experience, offered alongside the translation quality that led the company to choose Claude.